**Listing a model that is newer than your Claude Code version**

When a row in the `/model` picker names a model newer than the installed Claude Code version, Claude Code treats that model as unknown. From v2.1.257, the row can borrow the capabilities and effort defaults of a model the version does recognize, for instance `claude-opus-4-8`. Requests still carry the newer model's ID, and the row keeps its label. The borrowed ID goes in the `behavesAs` field, written next to `model` in the row's entry under `modelPicker` `options`:

```json
"behavesAs": "claude-opus-4-8"
```